Dana runs IT for a logistics firm. The finance team's Slack channel already lets Claude read reports from an AWS account, and she wants to set up the same IAM role for the operations team. In the Claude Tag admin settings she opens **Federated agent access**, goes to **Cloud roles**, clicks **Connect an AWS role**, enters the same ARN, and sees "This role is already connected in the bundle".

This message comes from a rule in Claude Tag's AWS role connections, which let Claude sign in to an IAM role with a short-lived identity token. Each role can be connected in one access bundle only, and this role already has that single connection. The **Cloud roles** table lists each connected role's ARN under **Role** and has an **Access bundle** column, so Dana can see which bundle holds the role.